**Case study: a product Q&A assistant in three stages**

A small team built an assistant on `claude-opus-5-6` with the Claude Messages API, using `search_result` blocks so that answers cite the company's own pages by source and title.

**Stage 1: known content.** The team began with top-level search results, called Method 2, in which blocks go directly into the user message. They had five pages already fetched, which is the situation this method fits. Sending all five at once, each with citations enabled, let them check citation behavior against text they knew well.

**Stage 2: repeated questions.** One long guide accompanied nearly every request. Marking its block with `"cache_control": {"type": "ephemeral"}` allowed reuse across requests for lower cost and latency, after the team confirmed that the guide met prompt caching's minimum length and other requirements.

**Stage 3: live retrieval.** As the catalog grew, they added a custom tool that returns `search_result` blocks, called Method 1, which is intended for real-time searches and dynamic RAG (retrieval-augmented generation). Two adjustments followed.

The tool's records had used a different source format from the pre-fetched pages. The team standardized sources across the application, corrected titles that no longer matched their content, and aligned the formatting.

The tool had also raised an error whenever nothing matched. It was changed to return a plain text block for failed or empty searches:

```json
{ "type": "text", "text": "No results found." }
```

With that block as the tool's output, `claude-opus-5-6` explains the empty result to the user and the conversation continues.